While teaching a workshop on sandboxed agents, Marcus gets a question from a student: when a network call is refused, what should the agent look at before it asks for anything to change?

Marcus answers with the `openshell-policy-advisor` skill from the anthropics/claude-quickstarts repository, which covers NVIDIA OpenShell sandboxes. When a request fails with `policy_denied` and the user's task still needs it, the skill's first two steps are both about reading. The agent reads the policy advisor guide and then inspects the policy currently in force:

```
/etc/openshell/skills/policy_advisor.md
http://policy.local/v1/policy/current
```

The first is a file inside the sandbox, and the second is the address of the current policy. Only after these steps does the skill have the agent submit the narrowest proposal to `http://policy.local/v1/proposals`, wait for the outcome, and retry once it is approved with `policy_reloaded: true`.